**Answering only the fast calls first**

*Claude made three tool calls in one response. Two finished, so I sent those results and held back the third. The Messages API replied `` `tool_use` ids were found without `tool_result` blocks immediately after ``. Can't I answer later?*

You can't skip it. Each call in a response needs a result in the very next message, and a missing one is the first cause of this 400 error. The second cause is other content, such as text, placed ahead of a call's result. So open the next message with results for all of the response's calls. With async tools, that includes a call to the `wait` tool. If the slow call's tool is a custom tool that Claude called directly and it returns no `tool_reference` blocks, its first result can have `status: "running"`.